From five days to about 30 minutes for a code review, and from months to weeks for a feature to reach engineering: Anthropic's article of October 28, 2026 reported these two changes at IDC Research (IDC). The faster handoff came from product managers making working prototypes ahead of engineering work, while IDC's engineers ran their tests in parallel. The tool both groups used was Claude Code.